**Q: Our LLM gateway wraps every upstream failure in a friendly in-house error format. I figured that's nicer for Claude Desktop on 3P users than a raw provider error about thinking blocks. Any downside?**

Yes. On models with preserved thinking, the provider can reject a request because of the earlier thinking blocks it carries, and your gateway needs to forward that rejection unchanged. When the provider's status code and error body reach the session as the provider sent them, the session removes the earlier thinking blocks and retries. The user sees only the reply, so the raw error never appears on screen.

To test error forwarding, send an oversized request through the gateway and confirm that the client receives the provider's status code and error body.